The Crustdata plugin for Claude has three abilities for recruiting and candidate sourcing. First, it finds candidates by title, skills, work history, education and location. Second, it searches the alumni of a company or of a school. Third, it reports movement at a company: who joined, who left, and where the people who left went.